A credit portfolio manager reads an academic article claiming a new predictor of returns. She wants to know whether the finding survives on her firm's own numbers before anyone builds on it, and she passes it to a researcher on the quant team.

Anthropic's guide "The AI Investment Firm" describes a paper-replication workflow for this case. The researcher gives Claude Code the paper as a PDF. Claude Code reconstructs the paper's methodology against the firm's internal data and tries to reproduce the result. It then runs out-of-sample checks, which test the finding on data it was not fitted to, along with robustness checks. At the end it writes a verdict and leaves the code ready for review, so the researcher can inspect how the conclusion was reached before reporting back to the portfolio manager.